The `agent.thread_context_compacted` event belongs to Claude Managed Agents and marks a compaction. Compaction here means reducing a session's conversation history so that it fits the context window, a beta capability that Managed Agents keeps always on. Every compaction emits the event, so a long session that is compacted three times produces `agent.thread_context_compacted` three times.